The text `cma-server` shows up in every model request from a trail-mapping app's agent. Nobody on the team typed it, and the developer wants to either rename it or remove it.

Renaming works, but removal doesn't. A self-hosted Claude Managed Agents server sends `metadata.user_id` with every model call on `anthropic`, on `foundry`, and on `gateway` with `format: anthropic-messages`. With nothing configured, the value is the label `cma-server`.

To replace the label, set `inference.metadata.user_id` (`CMA_INFERENCE__METADATA__USER_ID`). It holds one identifier, used for all calls, and the startup log prints it.

No setting turns `metadata.user_id` off. If the provider, or a proxy along the way, rejects the field, every model call fails, so any proxy that the team adds later has to accept it.